Region resolution is the order in which the beta Claude Platform on AWS client looks for an AWS region:

1. The client option `aws_region`, named `awsRegion` in TypeScript and PHP, `AWSRegion` in Go, `.region()` in Java and Rust, and `AwsClientOptions.AwsRegion` in C#.
2. The `AWS_REGION` environment variable.
3. `AWS_DEFAULT_REGION`, in every SDK except Java.
4. The AWS config file, in TypeScript and Rust.

Java differs in one more way: it reads the environment only when `AwsBackend.fromEnv()` is called.